Four kinds of material are collected when Anthropic's research-agent demo studies a market: industry reports and analysis, news and recent developments, expert commentary and predictions, and data and statistics. The agent is told to spawn researchers, the demo's web-searching subagents, to gather them. That instruction appears under "Research Approach" in the prompt of the `/market-trends` slash command, in the GitHub repository anthropics/claude-agent-sdk-demos.